Diego builds internal tools for a publishing house and runs several agents on Anthropic's platform. His colleagues keep asking where the definition of each agent lives, and he wants those definitions, along with their supporting pieces, kept in code with the rest of the company's infrastructure.

For this he can use the Anthropic Terraform provider, a beta release announced in the Claude changelog on Dec 3, 2026. Besides organization resources, the provider covers Claude Managed Agents resources, such as agents, environments, vaults, and skills. Once Diego manages these as code, changes to them go through the review, plan, and apply steps that his other infrastructure already uses. He installs the provider from the Terraform Registry with `source = "anthropics/anthropic"`. During the beta, resource types and arguments can change, so the code he writes for these resources may need updating.